**I was working on the transport in the `anthropic` Ruby gem and now all my streaming events show up at once at the very end. What did I break?**

Check the encoding header. Streaming requests in the Anthropic Ruby SDK send `accept-encoding: identity`; without it, every event arrives in one burst at the end, which matches what you describe. The repository's CLAUDE.md lists this among its transport slips, along with a related trap in the same layer: leaving `Net::HTTP#read_body` early takes `throw`/`catch`, not `break`.